A freelance SEO consultant is writing a one-page guide for a new assistant who will help check how clients' brands appear in AI search engines. He wants to explain the available actions in simple groups so the assistant can remember them.

The plugin he uses with Claude is Peec AI, which its Claude marketplace listing says monitors and analyzes brand visibility across AI search engines. Its eight tools fall into two groups by name.

Five are listing tools, each beginning with `list_`: `list_projects`, `list_brands`, `list_prompts`, `list_topics` and `list_tags`.

Three are report tools, each beginning with `get_` and ending in `_report`: `get_brand_report`, `get_domain_report` and `get_url_report`. Their names point to a brand, a domain and a URL respectively.

His guide can therefore use two headings, with five tools under the first and three under the second.